**Building a usage breakdown by app from Claude Compliance API sessions. How should my code bucket a bare `office_agents` value?**

Put it in an unknown bucket. `product_surface` identifies the product behind a session, and `office_agents` with no suffix does not say which app that was. It can come from Claude for Microsoft 365 or from the Claude add-ins for Google Docs, Google Sheets, and Google Slides. Only suffixed values such as `office_agents/word` or `office_agents/google_docs` name an app. In Python:

```python
def office_app(product_surface):
    if product_surface == "office_agents":
        return "unknown"
    return product_surface.removeprefix("office_agents/")
```

These sessions come from the local session endpoints, which are available only to Claude Enterprise organizations. Google add-in coverage is in beta.